**`plugins.versions.retrieve` and `plugins.versions.download`**

`client.beta.organization.plugins.versions.retrieve(version, *, plugin_id, **params)` reads one version of an organization plugin in the Anthropic Python SDK. It calls GET /v1/organizations/plugins/{plugin_id}/versions/{version} and returns a `BetaPluginVersion`. `versions.download(version, *, plugin_id, **params)` calls GET /v1/organizations/plugins/{plugin_id}/versions/{version}/content and returns a `BinaryAPIResponse`. Both methods are in beta, accept `version` as the first argument and require `plugin_id` by keyword.

```python
# client is an SDK client; the dicts hold request parameters
versions = client.beta.organization.plugins.versions
info = versions.retrieve(version, plugin_id=plugin_id, **retrieve_params)
content = versions.download(version, plugin_id=plugin_id, **download_params)
```